Running many Claude requests asynchronously means the outputs are collected later, after the work finishes. A Python program starts by assembling its work as a list of `Request` objects and hands it over with `client.messages.batches.create(requests=requests)`. It then checks progress through repeated calls to `client.messages.batches.retrieve(batch.id)` until `processing_status == "ended"`. Finally, looping over `client.messages.batches.results(batch.id)` yields the outputs. Prepare, create, poll and collect make up the end-to-end pattern of the Message Batches API in the Anthropic Python SDK.